**Q: I keep running into "session," "topic," "signature" and "MediaStream" while reading about the Zoom Video SDK. What does each one mean?**

These are the four key concepts of the Zoom Video SDK, as defined by the `build-zoom-video-sdk-app` skill in the partner-built Zoom plugin (anthropics/knowledge-work-plugins). A Session is a video session, and it is not a Zoom meeting. A Topic is the session's identifier, and it can be any string you choose. The Signature is a JWT used for authorization. MediaStream gives you control of the audio and video stream. In web code, the topic and signature are passed to `client.join(topic, signature, userName, password)`, and the MediaStream comes from `client.getMediaStream()`, which works only after the join.